**Confirming breakout room support in a Zoom Web SDK app**

To avoid trying to create breakout rooms where they are not supported, a Zoom Web SDK app can ask first and create second. The answer is the flag `isSupportBreakoutRoom` on `response.result`, and the creation call belongs inside the branch where the flag is true:

```javascript
ZoomMtg.BreakoutRoom.getBreakoutRoomOptions({
  success: (response) => {
    if (response.result.isSupportBreakoutRoom) {
      ZoomMtg.BreakoutRoom.createBreakoutRoom({
        data: 5,
        success: (response) => console.log('Rooms created:', response),
        error: (error) => console.error('Error:', error)
      });
    }
  }
});
```

The method that returns the flag is `ZoomMtg.BreakoutRoom.getBreakoutRoomOptions`, which the breakout-rooms reference in the Zoom plugin for Claude recommends for this purpose.